Beatriz, a logistics planner, worked out a delivery schedule with Claude inside her team's shared project. Her colleague says he can't see the conversation, so she has started pasting screenshots into an email.

He can't see it because chats within a Claude project are not shared by default, even when the project itself is shared on a Team or Enterprise plan. Chat sharing gives her a link to send instead:

1. Click the "Share" button in the upper right corner of the chat.
2. Click the "Share" button in the pop-up to create a shareable link.

The link leads to a snapshot of the chat, which includes all messages sent before sharing, along with any artifacts. Anything Beatriz sends after sharing remains private by default, although she can choose to update the snapshot to include new messages.